Getting the Sentry plugin for Claude Code in place, enabled at project scope, and then moving into a guided setup takes one script in the Sentry triage Managed Agents quickstart (anthropics/claude-quickstarts, directory `managed-agents/sentry`). The project-scope setting lives in `.claude/settings.json`, and the same script writes that file. It installs the plugin or updates it before the walkthrough begins. That script is `start.sh`.